What should a SPIFFE issuer put in `iss` so that its JWT-SVIDs, the signed tokens that identify workloads, work with the Claude API? It should put exactly what was registered on Anthropic's side. Under `discovery` mode, take the public URL of the trust domain's OIDC discovery endpoint and use it twice: once in the SPIFFE issuer's configuration (SPIRE calls the setting `jwt_issuer`), and once on the Workload Identity Federation issuer, in the field `issuer_url`.